Field archaeologists log finds in an app that sends photo sets to Claude, through the Claude API for some customers and Amazon Bedrock for others. The developer wants one preprocessing rule that avoids rejections everywhere, instead of separate branches per platform.

The rejection to avoid comes from a stricter per-image dimension limit, which applies to every image once a request contains more than 20 images. Either of two approaches stays clear of it on all platforms:

- Resize each image so that both width and height are 3,000 px or less.
- Hold the request to 20 or fewer image and document blocks combined.

The second option counts documents because Amazon Bedrock and Claude Models on Google Cloud (Google managed) include blocks such as PDFs in the threshold. For a trench with 45 finds, resizing lets the whole set travel in one request, subject to request size limits.